Suppose an app lets users paste links for Claude to read, and the developer cannot know in advance how large each page is. An average webpage uses about 2,500 tokens, while a large documentation page uses about 25,000, and fetched content in the conversation context is billed at standard token costs. To keep an unexpectedly large fetch from consuming excessive tokens, the developer picks a limit suited to the use case and budget and sets it in the web fetch tool's `max_content_tokens` parameter.